**Looking for `external_keys.attach`**

*I have an `ekey_...` ID for our customer-managed encryption key and assumed the Python SDK would give me something like `external_keys.attach(workspace)`. It doesn't. What am I missing?*

The link is set from the workspace side. In the Claude Admin API, `client.beta.organization.external_keys` handles `create` and `validate` for customer-managed encryption keys (CMEK), while attaching one is an ordinary workspace update that passes `external_key_id`:

```python
client.beta.organization.workspaces.update(
    "<workspace-id>",
    external_key_id="ekey_...",
)
```

The first argument is the ID of the workspace that should use the key, and `external_key_id` is the external key's ID. The `client.beta.organization` accessors are in SDK releases from August 26, 2026 on.